**Q: Checking my reading of the Zoho Books fields in the month-end-prep skill: `balance` is the unpaid part of a document, and the `bcy_*` fields are base currency. Have I got that right?**

Both are right. The skill's Zoho Books reference, in Anthropic's Small Business plugin, pairs `total`, the document total, with `balance`, what is still unpaid. Each document carries its own `currency_code` and `exchange_rate`, while `bcy_*` fields are in the base currency. Among the other key fields are `status` and `current_sub_status`, where `overdue` carries `due_days` as text, such as "Overdue by 323 days". The field `has_attachment` shows whether a receipt or document is attached, and `reminders_sent` with `last_reminder_sent_date` records the invoice chase history.